A contracts manager at a twelve-person company keeps agreements in a folder on her laptop. She has no contract management system or e-signature account, and she wonders whether a contract review tool is any use without them.

Anthropic's Commercial Counsel plugin (`commercial-legal`, in the GitHub repository anthropics/claude-for-legal) needs neither. During setup, its cold-start-interview skill names four kinds of integrations the plugin can work with:

- CLM (contract lifecycle management) systems such as Ironclad or Agiloft
- e-signature tools such as DocuSign
- document storage: Google Drive, SharePoint or Box
- Slack

The skill's script says, "You don't need all of these. Core features work with file access alone." When a feature depends on a connector she lacks, it falls back to a manual alternative instead of failing silently. She can run `/commercial-legal:cold-start-interview` with only her local files.